**`updated_at.gte` alone gets rejected**

*Question:* I added `updated_at.gte` to the Compliance API remote session list and left the sorting alone. Filters and sort order are normally independent, so why the 400? I was about to add `updated_at.lt` as well.

*Answer:* On this endpoint they are linked. The Claude Compliance API's `GET /v1/compliance/apps/sessions/remote` accepts `updated_at` filters only together with `order_by=updated_at`. Otherwise it returns a 400 `invalid_request_error`:

```text
updated_at filters require order_by=updated_at, which takes updated_at.gte and updated_at.gt.
```

Add `order_by=updated_at` and the lower bound will work, provided the first-page value is within the last 30 days and `organization_ids[]` is the only other filter. Skip `updated_at.lt`: the upper bounds `updated_at.lt` and `updated_at.lte` are not available, so only the lower bounds exist.